**Old credentials after asking a customer for new scopes**

Stored tokens for a customer become useless once an app redeems the code from a second approval that carries different scopes for the same user profile. In Claude Platform OAuth (beta), that exchange creates a connection that supersedes the first, so the app should switch to the tokens it just received. A similar loss follows when either side, customer or app, unlinks. In both cases the earlier `billing:attribution` connection's tokens are revoked, its active access token among them.